The Go version of the Model Context Protocol (MCP) tutorial "Build an MCP server" walks through writing a small weather server in Go. The server exposes two tools, `get_alerts` and `get_forecast`, where a tool is a function that an LLM can call with the user's approval. Both draw their data from the National Weather Service API. Once built, the server is connected to Claude for Desktop, which acts as the MCP host. Readers are expected to know Go already and to be familiar with LLMs like Claude.